The GREEN output of nda-review, the NDA triage skill in Anthropic's commercial-legal plugin (claude-for-legal repository), opens its summary with "No red flags identified under the playbook. Route for signature per standard process." A table follows, listing each playbook check with its pass/fail status and playbook reference:

```markdown
| Check | Status | Playbook reference |
|---|---|---|
```

The next step is either to submit to the standard NDA workflow in the team's CLM (contract lifecycle management system) or to send the NDA for signature to the approver named in the plugin's CLAUDE.md config.